**Learning whether Zoom SDK authentication succeeded on Windows**

The outcome of authentication reaches a Zoom Windows Meeting SDK app through a callback on a listener object. The app registers that object with `SetEvent` on the auth service, and the callback compares its `AuthResult` with `AUTHRET_SUCCESS` before raising an authenticated flag. In the Zoom plugin's example (anthropics/knowledge-work-plugins), the callback is `onAuthenticationReturn`, overridden in `MyAuthListener`, a class derived from `IAuthServiceEvent` that also has to supply the remaining methods the interface requires.

```cpp
authService->SetEvent(new MyAuthListener());

// in MyAuthListener : public IAuthServiceEvent
void onAuthenticationReturn(AuthResult ret) override {
    if (ret == AUTHRET_SUCCESS) {
        g_authenticated = true;
    }
}
```